An independent developer builds Claude-powered tools for several of his own side projects: a recipe planner, a study-card generator and a script that summarizes his reading notes. He would like each project to feel like its own compartment, with its own resources, its own collaborators and its own ceilings on cost and traffic.

Workspaces in the Anthropic API Console, which Anthropic introduced on September 10, 2024, fit that description. Anthropic describes them as "unique environments that enable you to organize resources, streamline access controls, and set custom spend and rate limits on a more granular level." Each project can therefore become a Workspace. Its resources are organized together, permissions are assigned for that Workspace, and a monthly spend limit and rate limits are set for it individually, with those rate limits staying within the overall organization rate limits.